**Printing CA fingerprints for a tunnel check**

A CA fingerprint identifies the certificate authority that an install of a Claude Enterprise MCP tunnel uses. After a setup token is revoked, print one for every install of the tunnel, counting stopped installs and those that share a cluster or host. On Helm, use each install's own name and cluster context. On Docker Compose, use each install's own deployment directory. An added host uses the CA of its first host. A forward proxy's CA is not expected among the certificates being compared.